**Indirect prompt injection: definition and reach**

The term indirect prompt injection describes an attacker embedding instructions in text that reaches Claude through a tool, with the goal of redirecting Claude. On Claude Platform the exposure isn't limited to async tools or to any one kind of tool. Any tool's output can carry text from a source that the developer doesn't control, and tickets, emails, build logs and fetched pages are all examples. Whoever can influence that text might be able to plant instructions in it.